**not set** is the marker the Claude for Manufacturing plugin writes on any line of the `### ERP scope` section of a plant profile that has not been answered yet. A line marked this way also goes on the gaps list. The ERP scope reference of the `onboarding` skill says such a line is never omitted, since a missing line would read as "nothing to configure."